User-defined client tools on Claude Platform leave two responsibilities with the developer. The first is execution: running the operation Claude asked for. The second is the agentic loop, the cycle of sending a request, receiving `tool_use` blocks, returning `tool_result` blocks and repeating while `stop_reason` is `"tool_use"`. Server-executed tools divide the work differently, because Anthropic handles execution and the developer reads the results instead of producing them.